Nine chapters, each made of one lesson plus accompanying exercises, form the main body of Anthropic's course on prompting Claude with Amazon Bedrock, and an appendix adds even more advanced methods. Learners are meant to go through the chapters in sequence, with `01_Basic Prompt Structure` as the starting point. This layout belongs to the Bedrock Edition of the Prompt Engineering Interactive Tutorial in the anthropics/courses GitHub repository.